**Q: Where does `/legal-response` in Anthropic's Legal Productivity Plugin get its templates, and what happens if our team hasn't written any yet?**

The legal-response skill tells Claude to look for response templates in local settings, for example `legal.local.md` or a templates directory. If templates are configured, Claude is to load the one that fits the inquiry type and identify its required variables: recipient name, dates and specific details.

A team with no templates can still use the command. In that case the skill gives Claude three instructions: inform you that no templates were found for that inquiry type, offer to help create a template, and provide a reasonable default response structure based on the inquiry type.